Nadia, a nurse educator, came back from three days of leave to find an email with a link to her old Claude chats. She clicked it and nothing opened. Her personal account is already closed, so she can't go back in to look.

The link came from choosing "Start fresh" and then "Download your data" while closing her personal Claude account from her Team or Enterprise organization account. Such links expire after 24 hours and may work only once, which would explain the failure after three days.

For a link that has expired or won't open, the step is to contact Support. An Owner of her organization may need to reach out on her behalf, so Nadia should be ready to ask that person to make the request.